**The marketplace was named, but Claude Code didn't update its catalog**

Several conditions explain an install that went ahead without refreshing. Check whether a refresh already happened in the past 30 seconds and whether `CLAUDE_CODE_DISABLE_NONESSENTIAL_TRAFFIC` is set. Then look at where the marketplace comes from: a seed directory, an inline `settings` source, or a local `file` or `directory` source all mean no refresh. A marketplace blocked by managed settings goes further, because Claude Code also refuses the install. These are the exceptions to the refresh that otherwise precedes a `name@marketplace` plugin install.